**What "pairwise" means for `sub` when signing in with Claude**

Pairwise describes how signing in with Claude, a Beta Service, assigns the `sub` claim in its ID tokens. The value belongs to a pair: one person's Claude account and one OAuth app. Within that pair it is stable, so repeated sign-ins to the same app produce the same `sub`. Any other app gets a different value for that account, and this holds even when both apps belong to the same developer.